A museum archivist sent Claude a group of requests to draft captions for photographs, and some photographs came back without a caption. He wants to know whether those requests broke or never ran. The Claude API's beta Message Batches API records the difference in each `BetaMessageBatchResult`, the processing result for one request in a Message Batch, which is a group of Message creation requests.

What the result contains depends on what happened. If processing was successful, it holds a Message output. If processing failed, it holds an error response. If processing was not attempted, it holds the reason why, such as cancellation or expiration. By reading the result for each uncaptioned photograph, the archivist can separate failed requests from those that were never attempted.